**The lock committed to the repository does nothing**

Dev leads a mobile team and wants company rules to govern what Claude Code may do. He added two keys to the project's settings file, yet teammates' own permission rules and hooks carry on as before.

Both keys are managed-only. Claude Code reads `allowManagedPermissionRulesOnly` and `allowManagedHooksOnly` solely from a managed source, meaning settings that the organization deploys, and they have no effect in user or project settings files. The first limits which permission rules from developers' settings apply. The second, when `true`, restricts which hooks run.

Dev should have an administrator deploy them, for example in `managed-settings.json` (on macOS, `/Library/Application Support/ClaudeCode/managed-settings.json`):

```json
{
  "allowManagedPermissionRulesOnly": true,
  "allowManagedHooksOnly": true
}
```

Before placing another key, he can check the Scope column of the Claude Code settings reference index, which says whether it is managed-only.